**`createDisposition` and `writeDisposition` in BigQuery**

`createDisposition` and `writeDisposition` are fields of the `configuration.query` object in a BigQuery query job. The bigquery-api skill in Anthropic's claude-tag-plugins repository gives two values for `createDisposition`: `CREATE_IF_NEEDED`, the default, and `CREATE_NEVER`. It gives three for `writeDisposition`: `WRITE_EMPTY`, `WRITE_TRUNCATE` and `WRITE_APPEND`. The default among those, `WRITE_EMPTY`, fails if the destination has data.

```json
"createDisposition": "CREATE_IF_NEEDED",
"writeDisposition": "WRITE_TRUNCATE"
```